Priya maintains an internal question-answering tool for a manufacturing company. She built two separate searches over the same reports: one matches on meaning, the other on exact words. Staff have to guess which one to use for each question.

The fix is a multi-index (hybrid) RAG pipeline, the retrieval design taught in the Claude Academy course on Claude with Google Cloud's Vertex AI. It joins semantic search, which uses vector embeddings, with lexical search, which uses BM25, into one unified search pipeline. Each question runs through both searches in parallel, and their results are merged into one ranking.

Because the hybrid pipeline pairs semantic understanding with exact keyword matching, it gives more accurate and more robust retrieval than either method alone, across a wider range of query types. Priya's staff can then ask every question in one place.